**Reading one RBAC Role through the Claude API**

The Claude API includes an endpoint named Get RBAC Role, which looks up a single RBAC Role when you already know that role's ID. It is a `GET` request to `/v1/organizations/rbac_roles/{rbac_role_id}`, and it is part of the RBAC Roles API. Only Claude Enterprise organizations can use the RBAC Roles API, so this lookup is closed to every other kind of organization.

The request needs exactly one path parameter. `rbac_role_id` is a string, and its value is the ID of the RBAC Role that you want back. In the documented example, that ID is `rbac_role_016J8xVtKpDq3Wy9ZmN2hR4s`, which starts with the prefix `rbac_role_`. Placing that value in the path gives `/v1/organizations/rbac_roles/rbac_role_016J8xVtKpDq3Wy9ZmN2hR4s`.

Get RBAC Role sits among the beta organization endpoints of the Claude API reference, and its return type carries the beta label in its name: the endpoint returns a `BetaRBACRole` object. The example of such an object has six top-level fields. `id` is the role's identifier, `display_name` reads "Project Editor" in the example, `source` is a nested object, and `type` has the value `"rbac_role"`. The remaining two, `created_at` and `updated_at`, are timestamps written in a form like `2024-10-30T23:58:27.427722Z`.